**Q: I saved the settings for Claude on Google Cloud (Anthropic managed). How can I tell Claude Code really picked them up?**

Run `claude`, then enter `/status` at the Claude Code prompt and read three lines:

- `API provider` should contain `on Google Cloud`.
- `GCP project` should show your project ID.
- `Workspace ID` should show the workspace ID you saved.

Next, send a short prompt such as `Hello, Claude`. A reply confirms that your credentials and IAM role work on Claude Models on Google Cloud (Anthropic managed). Be aware that if `GOOGLE_APPLICATION_CREDENTIALS` is set, the reply came through the file it names and not your sign-in. A login request, a different provider, or a missing `API provider` line needs fixing before you continue.